Interleaved thinking lets Claude reason again after each tool result, and every such round has a cost in two forms. The round is first billed as output tokens. It is then billed as input tokens for the rest of the turn. This matters on Claude Platform when a developer estimates the cost of a task with many tool calls, since thinking can appear after any of the results rather than only once at the start of the turn.